`event.delta.type` is the value to branch on when Python SDK code handles `content_block_delta` events from a Claude Messages API stream. A `"thinking_delta"` keeps its content in `delta.thinking`, while a `"text_delta"` keeps the answer in `delta.text`. Iterate over the stream object itself to get events, and test `event.type` before reading the delta.

```python
import anthropic

client = anthropic.Anthropic()

with client.messages.stream(
    model="claude-opus-5-6",
    max_tokens=20000,
    thinking={"type": "adaptive", "display": "summarized"},
    messages=[
        {"role": "user", "content": "Plan a no-downtime move of a 2 TB orders table."}
    ],
) as stream:
    for event in stream:
        if event.type == "content_block_delta":
            delta = event.delta
            match delta.type:
                case "thinking_delta":
                    print(delta.thinking, end="", flush=True)
                case "text_delta":
                    print(delta.text, end="", flush=True)
```